**Q: I dispatch Claude Code background sessions from a folder that isn't a git repo, and my `WorktreeCreate` hook fails there. Will the session be unable to edit files?**

Not on Claude Code v2.1.203 or later. That release changed things so that a `WorktreeCreate` hook that fails outside a git repository no longer blocks the background session from editing files. On earlier versions, such a failure did block edits.

The change was specific to a hook failure outside a git repository, which is your situation. Background sessions are full Claude Code conversations that keep running without a terminal attached. You manage them in agent view, opened with `claude agents`, which is in research preview.